**`claude remote-control` sessions and auto mode**

`claude remote-control` runs sessions on a user's own computer, including sessions started on claude.ai. Claude Code 2.1.361 (January 6, 2027) changed which mode such a session uses. A session started on claude.ai uses auto mode when two conditions hold: auto mode is the computer's default, and the user picks no mode.